An overnight deployment left Rafael with an HTTP 503 from a plugin upload. His monitoring labeled it a total failure, and he assumed none of the files had reached the server.

The error code tells a different story. When Create Plugin Version in the Claude Enterprise Plugins API answers 503 with `error_code` `registration_pending`, the version was stored but is not yet usable. A later version create on the same Plugin completes it.

Rafael's script should therefore look at `error.details.error_code` in the response body before deciding what a 503 means. If the value is `registration_pending`, the next step is another `POST /v1/organizations/plugins/{plugin_id}/versions` for that same `plugin_id`. Until that later request is made, he shouldn't tell the team that the stored version is ready to use.